**Where to look after a `permission_error`**

`permission_error` (HTTP 403) tells you that the API key on a Claude API request lacks permission to use the specified resource. Open the Claude Console and review two things: the organization's access and the workspace settings. A further cause exists in Claude Code and the Claude Agent SDK, where continuing a conversation from another organization can also return a 403.